**Three misconceptions about async tools and the beta Messages API**

Async tools are a Claude Messages API feature for custom tools that take minutes. The application returns a `tool_result` with `status: "running"`, declares a wait tool of type `wait_20261101`, and sends the real result later.

**"Async tools are in beta, so I need a header."** They have no beta header and work through `client.messages.create`. The beta path matters only when another feature demands it. A program that adds server-side `fallbacks`, for instance, calls `client.beta.messages.create` and sends the beta header that belongs to `fallbacks`. Fallback models have a rule of their own when combined with async tools, so check it before enabling them.

**"The beta types lack `status`, so the loop must be rewritten."** In both the Python and the TypeScript SDK, the beta types carry `status` and the wait tool. A loop keeps its logic and changes the `create` call and the names of its types.

**"Python and TypeScript name the beta types alike."** Three names match, one differs, and they live in different places:

| Holds | Python, from `anthropic.types.beta` | TypeScript |
| --- | --- | --- |
| A tool definition | `BetaToolUnionParam` | `Anthropic.Beta.BetaToolUnion` |
| A message | `BetaMessageParam` | `Anthropic.Beta.BetaMessageParam` |
| A tool result | `BetaToolResultBlockParam` | `Anthropic.Beta.BetaToolResultBlockParam` |
| A block of the response | `BetaContentBlock` | `Anthropic.Beta.BetaContentBlock` |

The tool type ends in `Param` in Python only. A Python annotation therefore goes from `list[ToolUnionParam]` to `list[BetaToolUnionParam]`, while a TypeScript one goes from `Anthropic.ToolUnion[]` to `Anthropic.Beta.BetaToolUnion[]`.